Priya, a backend developer, watched her agent fail to fetch a web page from inside its locked-down container, and she did not want to rebuild everything to let one site through. She was running the NVIDIA OpenShell self-hosted sandbox demo in anthropics/claude-quickstarts (`managed-agents/self-hosted-sandboxes/openshell`), where each Claude Managed Agents session gets its own policy-governed sandbox. Network rules there can be edited after the sandbox exists, whether it is running or stopped. With `$sandbox` holding the sandbox's name, this lets curl reach example.com:

```sh
openshell policy update "$sandbox" \
  --rule-name example \
  --binary /usr/bin/curl \
  --add-endpoint example.com:443:read-only:rest:enforce
```

If the sandbox is stopped, sending the session a message restarts it. When she no longer needs the access, she removes the rule by its name:

```sh
openshell policy update "$sandbox" --remove-rule example
```